**Glossary: permission terms in Claude Managed Agents**

**Permission policy.** The setting, written as `"permission_policy": {"type": ...}`, that governs whether a tool's calls run automatically, wait for approval, or are evaluated one by one by the server. It applies to three kinds of tool: the agent toolset (the prebuilt tools in `agent_toolset_20260401`), MCP toolsets (`mcp_toolset`), and custom tools.

**`always_allow`.** A fixed policy under which the tool executes with no approval step. Both the agent toolset and custom tools use it when no policy is given.

**`always_ask`.** The opposite fixed policy. The session emits `session.status_idle` with `stop_reason.type: requires_action` and stays paused until your client sends a `user.tool_confirmation` event. With async tools, only the call that needs confirmation waits, and `session.status_idle` might not be emitted. MCP toolsets use this policy when none is given.

**`auto`.** A policy with no fixed answer. For each call the server weighs the tool, the input of that call and what the session contains so far. It then does one of three things: runs the call, denies it, or pauses for your approval. No toolset starts here, whether agent or MCP, so you opt in by setting `{"type": "auto"}`.

**Custom tool.** A tool that your application executes after the agent emits an `agent.custom_tool_use` event. Policies cover it, but because the code runs on your side, acting on the outcome is your application's job. Under `always_allow`, "executes automatically" means that the call is delivered to your application marked `allow`, and your code then runs it.